**`advisor` in `multiagent_20261001` (Claude Managed Agents)**

`advisor` is the member of a `multiagent_20261001` configuration that decides whether the session's primary thread can consult an advisor model. It is set under `multiagent` in the Claude Managed Agents Create Agent request (`POST /v1/agents`, beta, header value `managed-agents-2026-04-01`). With `"type": "enabled"`, the primary thread can consult the named model mid-turn, and `model` is required. With `"type": "disabled"`, which is the default, the agent has no advisor.

```json
{
  "multiagent": {
    "type": "multiagent_20261001",
    "advisor": {"type": "enabled", "model": "<advisor-model-id>"}
  }
}
```